The code that follows a client tool loop on the Claude API has two outcomes to cover. Claude may have delivered its final answer, or it may have stopped for some other reason that the application should handle. Both lead out of the loop, which goes on running the application's tools only while the response says `"tool_use"`. The field to inspect is `stop_reason`, and values such as `"refusal"`, `"stop_sequence"`, `"max_tokens"` and `"end_turn"` all cause the exit.